A regional sales director named Tomasz has finished walking through the quarter's results in a conversation with Claude. Now three audiences want it: the board prefers a document, his team wants a link, and an analyst wants to keep working with the figures in a spreadsheet.

If Tomasz built that account with the Zebra BI plugin for Claude, he has a format for each. A data story made with the plugin, meaning a key message with supporting messages and charts, can be exported as a PDF, as a shareable artifact page, or as PowerPoint and Excel files with live Zebra BI visuals. He sends the board the PDF, shares the artifact page with his team, and hands the analyst the Excel file, whose Zebra BI visuals are live.